**"Goldfish → colleague"**

"Goldfish → colleague" is how the "Agents that remember" workshop (Code with Claude 2026, in anthropics/cwc-workshops) sums up the effect of Dreaming on a Claude Managed Agent. Its talking point is that the agent now recalls facts from sessions it never participated in. The workshop attributes this to Dreaming, a batch job, having consolidated the historical transcripts into the memory store the agent is reading from.